**What the Agent Skills API quickstart covers**

The Agent Skills API quickstart is a tutorial on creating documents with the Claude API in under 10 minutes. Its worked example is a PowerPoint presentation. It begins by listing the Skills that are available, then shows how to enable Skills, make a request, and access the file that Claude generates. Agent Skills extend Claude with specialized expertise for tasks such as building documents.